Whether a request names a particular clause decides what kind of answer it gets. "Find the indemnity", "how did [term] change" or "where's the [clause]" points at one provision and calls for a provision trace, called Mode 2. A request with no clause named, like "summarize amendments", "what changed" or "what does this contract look like now", gets Mode 1, a summary of every change. This split is how the amendment-history skill operates in the commercial-legal plugin of Anthropic's claude-for-legal repository.